The Post-hoc Analyzer agent of the skill-creator plugin produces actionable suggestions aimed at the skill that lost a blind comparison. The suggestions cover specific instruction changes to make, tools or scripts to add or modify, examples to include, and edge cases to address. The agent is told to prioritize them by impact and to focus on changes that would have changed the outcome.